A florist's delivery-routing assistant goes silent whenever the mapping service throws an exception, and once did so after a brief network failure while reporting a result. The Python client uses the simple streaming loop for custom tools in Claude Managed Agents (beta), which stops on a tool error or a failed send.

The reference custom tool loop handles both. It catches the exception from `call_tool`, the developer's function that runs the tool, and reports it as an error result:

```python
async def run(call) -> None:
    is_error = False
    try:
        text = await call_tool(call.name, call.input)
    except Exception as error:
        text, is_error = f"Tool failed: {error}", True
    await send(
        {
            "type": "user.custom_tool_result",
            "custom_tool_use_id": call.id,
            "content": [{"type": "text", "text": text or "(no output)"}],
            "is_error": is_error,
        }
    )
```

Its `send` helper retries after 10 seconds on 408, 409, 429 and server errors. It raises on 401 and 403, and drops the event on other statuses below 500, which a retry cannot change.